A service owner at an insurance firm has seen an afternoon release take down a customer page while everyone was in meetings. She wants to know what an unattended Claude agent would actually do.

Claude Academy's AI-native SDLC playbook works through such a case. A claim status panel caches each answer for 60 seconds, and a release at 13:52 sets that cache to zero. Every page view now reaches claims-core, an older system that allows 50 requests a second and starts refusing them. At 14:00 the detection script reports a 5xx reading of 1.9 against a mean of 0.2, above three standard deviations (3σ). That tier holds the agent to two routes: a pull request or the pre-approved rollback-deploy runbook. Because a release went out minutes before the breach, the agent runs the runbook. It then writes its findings as intent.md, the Stage 1 planning format.